# Worked example: sorting the Docusign plugin's tools by verb

The Docusign plugin in the Claude marketplace lists 24 tools, which span users and accounts, envelopes, templates, recipients, reminders, agreements and workflows. Every name starts with a verb, so sorting by that verb is a practical way to learn the list. This example sorts twelve of the tools: the nine for envelopes and templates and the three for recipients and reminders.

**Step 1: collect the "get" names.** There are three, `getEnvelopes`, `getEnvelope` and `getTemplates`.

**Step 2: collect the "create" names.** Two tools qualify, `createEnvelope` and `createEnvelopeWithDocuments`.

**Step 3: collect the "update" names.** The envelope group supplies `updateEnvelope` and `updateEnvelopeTabs`, and the recipient group adds `updateEnvelopeRecipients`, for three in all.

**Step 4: collect the "list" names.** These are `listEnvelopeDocuments` from the envelope group and `listRecipients` from the recipient group.

**Step 5: place the remainder.** Two verbs occur once each, in `resolveEnvelopeSendMethod` and in the reminder tool `sendReminder`.

**Check.** Adding 3, 2, 3, 2 and 2 gives 12, which is half of the plugin's 24 tools.

The sort also shows how the verbs are spread across the Docusign plugin. Every tool that begins with "create", "update", "list", "resolve" or "send" belongs to these twelve. In the other half, which covers users, accounts, agreements and workflows, eleven names begin with "get" and one begins with "trigger".